An accumulator, in Claude Managed Agents live previews, is the client-side component that collects the text fragments streamed during generation and later swaps them for the buffered `agent.message` event. Its scope is a single stream connection. Each connection previews only the thread it is reading, so a client that holds several streams open runs one accumulator instance for each of them. An application reading the session-level stream plus two subagent thread streams therefore has three connections and three accumulators.